**Pull-based Claude ticket routing: at what point does a ticket get routed?**

At pull time. In a pull-based integration, your code is the side that starts the exchange: it pulls the latest tickets from the support ticket system according to a schedule that you set, and it routes those tickets with your Claude-based script when the pull happens. With an hourly schedule, for instance, a ticket that arrives just after one pull waits for the next. This is the reverse of a push-based integration, where the ticket system triggers your routing service with a webhook event. Set the schedule with care, since too low a frequency can make routing overly slow and too high a frequency can cause unnecessary calls.